Switching an iMessage channel in Claude Code from `pairing` back to an allowlist takes one command, `/imessage:access policy allowlist`. The switch matters because `pairing` auto-replies a code to each contact who texts the Mac. Claude is instructed to raise this right away and offer the command unprompted whenever the current policy is `pairing`, an instruction that comes from the iMessage plugin's `/imessage:configure` skill.